**Other package managers and Linux distributions in the Claude Code cloud default allowlist**

The default allowed domains for Claude Code cloud environments include packagist.org (PHP Composer), nuget.org (.NET NuGet), pub.dev (Dart/Flutter), hex.pm (Elixir/Erlang), cpan.org and metacpan.org (Perl), cocoapods.org (iOS/macOS), hackage.haskell.org and swift.org. Linux distribution entries include `*.ubuntu.com`, launchpad.net and `*.nixos.org`. Sessions can reach these under **Limited** network access with **Allow package managers** checked. An organization with the unified HIPAA configuration applied should check that configuration's network access rules.